To guard against accidental deletions, a music-practice app's team made every Google Cloud bucket keep objects for a minimum period and hold deleted ones in a recoverable state. A developer there is now preparing a project for a bucket that will receive data from Anthropic.

Both habits need checking first. Customer-owned storage, part of Enterprise Frontier Safeguards (EFS, beta), places a workspace's Sealed Safety Data in your own cloud account, and its Google Cloud setup has a requirement for each of two Cloud Storage organization policies:

| Policy | Requirement |
| --- | --- |
| `constraints/storage.softDeletePolicySeconds` | Allows 0 |
| `constraints/storage.retentionPolicySeconds` | Doesn't apply to this project |

Note the difference: the soft-delete policy needs 0 among its allowed values, while the retention policy can't apply to the bucket's project at all. Settle both before applying the Terraform file from the Claude Console.